Moving a Claude Opus 5.6 workload from the Claude API to Claude Platform on AWS, or to either the Google managed or the Anthropic managed form of Claude Models on Google Cloud, leaves the model ID as `claude-opus-5-6`. Microsoft Foundry keeps that ID as well, provided the hosting option is **Hosted on Anthropic**, which this model requires there. A move to Amazon Bedrock (bedrock-runtime) does change the string, to `global.anthropic.claude-opus-5-6`.